**A conversation about broken tool JSON in a Claude streaming agent**

Two engineers were pairing on an agent that uses the tool runner of the Claude TypeScript SDK (`client.beta.messages.toolRunner`, beta namespace) with `stream: true`.

"Our tools use `betaZodTool`," said the first. "Bad input is handled already, isn't it?"

"Part of it is," her colleague replied. "The runner checks every input against the Zod schema before calling `run`. That stops missing or mistyped fields that the tolerant streaming parser accepted. JSON that can't be parsed at all is a separate case. It rejects the `for await` loop."

"Then we catch it and send Claude a tool result flagged `is_error`."

"We can't. A tool result answers a `tool_use_id`, and the `tool_use` block never completed, so there's no ID. We re-issue the turn."

He typed the outline:

```typescript
for (let attempt = 0; ; attempt++) {
  try {
    for await (const messageStream of runner) {
      const message = await messageStream.finalMessage();
      attempt = 0; // the turn completed
      // check message.stop_reason here
    }
    break;
  } catch (err) {
    if (err instanceof Anthropic.APIError || attempt >= 2) throw err;
    runner = client.beta.messages.toolRunner({ ...runner.params });
  }
}
```

"Why build another runner?" she asked.

"A consumed runner can't be iterated again, so `runner` is declared with `let`. `runner.params` holds the conversation so far, without the failed turn, which means finished tool calls aren't repeated."

"And the `if`?"

"API errors are rethrown instead of retried. The counter limits consecutive failures, which is why a completed turn resets it."